**How do I use my own Google Cloud KMS key with Claude on Google Cloud?**

*New to this. I have Claude Models on Google Cloud (Anthropic managed) set up and would like to try my own encryption key. Where do I begin?*

The feature is called customer-managed encryption keys (CMEK), and the first step is a conversation with Anthropic. Ask your Anthropic account representative to turn on CMEK for the Anthropic organization that your Google Cloud setup created.

After CMEK is on, open the Claude Console and follow the guide "Set up CMEK with Google Cloud KMS." It takes you through four actions on the key: create it, add it, verify it, and attach it. For the steps performed in the Claude Console, select the guide's **Claude Platform** tab.